`cleared` and `lapsed` are the `action` values that mark the end of a Security posture attestation on `org_security_control_attestation_updated` activities in the Activity Feed of Anthropic's Compliance API. `cleared` means that a person cleared it: the `actor` is a `user_actor`, and neither `status` nor `review_date` is present. `lapsed` means that it ended automatically: the `actor` is a `system_actor`, and `status` still holds the value that ended.